Your team's responses under `review-responses/` can be read and listed, but not written, changed, or deleted, by the IAM role that handles Safety Cases in customer-owned storage on Amazon S3 (Enterprise Frontier Safeguards, beta). Through that role, Anthropic writes, reads, and lists cases in `review-cases/`, writes summaries to `review-summaries/` and Safety Notices to `review-notices/`, and can permanently delete all three. It has `kms:GenerateDataKey` and `kms:Decrypt` on your bucket's KMS key and no ability to read a Transcript. The role's name ends in `review`.